**`results.jsonl` versus `trajectory/scores.tsv`**

`results.jsonl` and `trajectory/scores.tsv` give different views of the cases in an eval hill-climbing flow for a Claude-powered app. The first lists a case's score on every metric. The second follows how the case has moved over all prior rounds. The analyzer subagent, which proposes the next change, gets only the train rows of each file, delivered with the previous round's train-split traces. Rows for held-out test cases are left out.